The IT help desk at a Claude Enterprise organization keeps getting tickets like "Claude got stuck filling in the travel portal from my browser." Technicians ask for screenshots, which rarely show enough. A developer on the team wants the session transcript attached to the ticket.

The Compliance API can supply it. On September 18, 2026, its local session endpoints, which cover sessions on users' machines, began returning transcripts of Claude in Chrome sessions as well. These sessions are identified by the `product_surface` value `claude_in_chrome`, which lets the help-desk tool tell them apart from other session types.

No new credential type is involved: access uses the organization's existing Compliance Access Key with the `read:compliance_user_data` scope. The capability was released in beta and for Claude Enterprise organizations.